A 400 error that appears after moving extended thinking code to Opus 4.7 or later, Sonnet 5 or later, or Fable / Mythos 5, 5.1 or 5.2 may come from a leftover thinking budget. Those models reject the `budget_tokens` field because the Claude API removed it for them. Opus 4.6 and Sonnet 4.6 sit one step earlier, with `budget_tokens` marked deprecated. The replacement in Python is adaptive thinking:

```python
thinking={"type": "adaptive"}  # no budget_tokens
```